A high school junior has finished a draft essay two days early. She would like to know how it measures up to what her teacher expects while there's still time to revise.

MagicSchool's writing feedback tool handles this case. MagicSchool is an AI copilot for educators and students that uses Claude. First, the teacher customizes assessment criteria for the assignment. The student then uploads her draft and receives instant, constructive feedback aligned with the teacher's expectations. She can also engage with the AI about the feedback to deepen her understanding.

Founder Adeel Khan describes a benefit on each side. "The student gets a low-stakes opportunity to improve their essay before turning it in," he explains. "The teacher gets higher quality essays to grade." Anthropic's case study presents the tool as an example of responsible AI-assisted learning.